**My reviewer flagged `system: @./prompt.txt` in our `ant` YAML. What's wrong with it?**

*A teammate told me to add quotes. Does `@` mean something to Anthropic's `ant` CLI?*

It does. Inside a stdin body or a structured flag value (a flag that takes YAML or JSON, such as `--tool` or `--message`), `ant` treats any string beginning with `@` as a file reference and substitutes that file's contents. Quote the reference:

```sh
ant beta:agents create <<'YAML'
name: '\@triage'
model: claude-opus-5-6
system: "@./prompt.txt"
YAML
```

Here `system` receives the text of `prompt.txt`. The `name` line shows the opposite case: when you want an actual `@` at the start of a string in either of those two places, write `\@`, leaving the value unquoted or wrapping it in single quotes.